Amara started a Claude Code session in her API repository and later attached the documentation folder to it. The next morning she opens a terminal in the documentation folder and hopes to pick the conversation up from there. Her company also routes requests through its own gateway, and she wants the model menu to show the labels that her team chose.

Claude Code 2.1.118 handles both. The `--continue` and `--resume` flags now find sessions that added the current directory via `/add-dir`, so either flag can locate her session from the documentation folder:

```bash
claude --resume
```

For the menu, the `/model` picker honors the `ANTHROPIC_DEFAULT_*_MODEL_NAME` and `_DESCRIPTION` overrides when a custom `ANTHROPIC_BASE_URL` gateway is in use. With those overrides set, the picker uses her team's names and descriptions.